**A leaked access token is not revoked by a new approval**

Asking a customer to approve again leaves an exposed access token unrevoked, so after a leak you unlink the customer first and request the approval second. Without a leak, leave the active connection alone and send the customer to approve with an unchanged `scope` to receive a new access token. These rules in Linked billing (Claude Platform OAuth, beta) are for a connection with no refresh token, which is one whose customer never approved `offline_access`.